# Four refusal codes, sorted by who has to act

Linked billing, part of Claude Platform OAuth (beta), lets an app send Claude API requests that a customer's own Claude organization pays for. Among the refusals such a request can meet are two `403` codes and two `402` codes. On `/v1/messages`, the code is in `error.details.error_code`.

| Status | Code | Where to look first |
| --- | --- | --- |
| 403 | `user_profile_not_billable` | The credential on your request |
| 403 | `linked_billing_required` | Whom your request bills |
| 402 | `linked_organization_spend_limit_reached` | The customer's caps and credits |
| 402 | `linked_organization_billing_unavailable` | The customer's account and credits |

`linked_billing_required` means that Anthropic has limited your organization to billing customers. Begin by asking whether the request bills a customer at all. It does so by setting `bill_to: "user_profile"` in `billing_policy` or by carrying a customer's access token, and a request with neither is refused. Falling back to paying yourself fails, because such an organization can't pay for requests.

The spend limit code needs someone at the customer with the Admin or Billing role. In the Claude Console, that person can set or raise the cap for your app under Linked platforms, raise the monthly limit under Spend limits, or buy credits. A cap set for your app replaces their default cap for all linked platforms. The response doesn't identify the cause, and a balance above $0 USD can still be refused because some credits can't pay for these requests.

For `linked_organization_billing_unavailable`, timing carries the meaning. Before a reply starts, Anthropic can't bill the organization, perhaps because it's suspended, and gives no reason. Once a reply has started, exhausted credit is the usual cause, though a suspension can cut a reply too. Non-streamed requests return HTTP `402` in both cases, so ask the customer to check their account and billing status and to buy credits.